To get the parties, premises, rent and escalations, expenses, deposit, renewal, termination, assignment, holdover and more out of a lease and into one summary, a user can attach the lease and receive an abstract of it. That attach-and-abstract workflow is what the CREparser Lease Abstraction connector, listed in the Claude marketplace, offers to people who add it to Claude.